Data retention on Claude Platform on AWS follows the same policy as the first-party Claude API. Zero Data Retention, abbreviated ZDR, is offered on request, and the way to enable it for an organization is to contact the organization's Anthropic account representative. One caution applies after that step: a ZDR arrangement might not cover every model.